A veterinary clinic asked Arjun to hold callers in a holding area until staff bring them into the actual video consultation. His Zoom Video SDK Web build handles ordinary joins well, but the handoff between the two is unreliable, and he suspects browser policy settings as well.

The Video SDK Web preflight runbook in the Zoom plugin for Claude has an entry for this under "Field Pitfalls (Custom Flows)". For waiting-room to main-session transfers and for browser/CSP edge cases, it directs the reader to another file, `troubleshooting/common-issues.md`, and specifically to the part titled "Real-World Integration Pitfalls (Custom Waiting Room Flows)". The runbook itself gives only the pointer, so Arjun opens that file and reviews that part for both his transfer problem and his browser concern.